**`glob`, `grep` and `read` tool configs in `anthropic_beta_agents`**

`glob`, `grep` and `read` are three entries under `items.tools.agent_toolset_20260401.configs` in the `anthropic_beta_agents` data source of the Anthropic Terraform provider (`anthropics/anthropic`), which is in public beta. All three share one shape made of two read-only attributes. The first, `enabled`, is a Boolean. The second, `permission_policy`, is a nested Attributes block described as the permission policy for tool execution.

```text
items.tools.agent_toolset_20260401.configs.glob
items.tools.agent_toolset_20260401.configs.grep
items.tools.agent_toolset_20260401.configs.read
  enabled            (Boolean)
  permission_policy  (Attributes)
```